**Reading `model` on a refusal after fallback**

The `model` field of a Claude API response helps explain a refusal that returns even though fallback (retrying a refused request on another model) is set up. The most common cause is that every model declined. In that case the response is the refusal from the last model, and `model` holds that model's name. The general procedure is to find the cause in the response, then retry on another model in the application's own code, provided the refusal category allows a retry.